**Am I right that Factory gives enterprises some way to keep control over what its autonomous agents do?**

You're right. Factory, the autonomous software engineering platform powered by Claude, names three mechanisms for maintaining control: approvals, policies and audit trails. They apply to the autonomous engineering that Factory carries out with its agents, which are called Droids. On its Claude Marketplace listing, these three appear under the capability "Maintain control," and the same listing describes the platform's overall approach as "governed autonomous engineering" for enterprises that build and operate production software.